**Q: What should my Python MCP tool do when Claude asks for a document that doesn't exist? Do I need to learn some special error format?**

Raise an ordinary Python exception. In version 1 of the MCP Python SDK (`"mcp[cli]<2"`), error handling integrates naturally with Python exceptions. A document tool can check the ID first and raise a `ValueError` when it is missing:

```python
@mcp.tool(
    name="read_doc_contents",
    description="Read the contents of a document and return it as a string."
)
def read_document(
    doc_id: str = Field(description="Id of the document to read")
):
    if doc_id not in docs:
        raise ValueError(f"Doc with id {doc_id} not found")

    return docs[doc_id]
```

Here `mcp` is the `FastMCP` server, `Field` is imported from `pydantic`, and `docs` is an in-memory dictionary that maps document IDs to content. The check catches requests for non-existent documents before the lookup runs.